**I assumed that setting `allowClaudeInChromeWithManagedMcp` to `true` beats every other MCP rule in Claude Code. Chrome is still blocked in my terminal. Why?**

That key removes only one block: the one a deployed `managed-mcp.json` places on the built-in Claude in Chrome server in terminal sessions. It doesn't override the denylist. If `deniedMcpServers`, the Claude Code setting that blocks specific MCP servers, has an entry for `claude-in-chrome`, the server stays blocked in terminal sessions even while `allowClaudeInChromeWithManagedMcp` is `true`.

Look through your settings for a denylist entry naming `claude-in-chrome` and remove it if you want the server to run. Also confirm that the allow key sits in the device's own managed settings and that Claude Code is v2.1.282 or later.